For data handling, thinking titles carry two different statuses. This beta feature of the Claude Messages API, which streams short status lines while Claude thinks, is eligible for zero data retention, with restrictions that apply to Covered Models. It is not eligible for HIPAA, and a HIPAA-enabled organization that sends the `thinking-display-titles-2026-12-01` header receives a 400 error. Both statuses describe requests to `/v1/messages` that use `display: "titles"`.